A Claude scheduled task, a saved prompt that Claude runs automatically on a schedule, can be created in two ways. A user can give a prompt and pick a schedule under Scheduled in the sidebar, or the user can ask Claude to set it up. A natural-language request like "every day at 6am" is enough to create one, and most scheduled tasks get created that way.